The `CLAUDE.md` practice profile holds the user-specific configuration of the `ip-legal` plugin in Anthropic's claude-for-legal repository. The plugin reads it from this path, which survives plugin updates:

```
~/.claude/plugins/config/claude-for-legal/ip-legal/CLAUDE.md
```

Running `/ip-legal:cold-start-interview` writes the populated file there, and afterwards the user edits it directly when something changes. The `CLAUDE.md` shipped inside the plugin is only a template, replaced on every upgrade.